**Q: I typed a Claude Code slash command and got "Unknown command", but I know it exists. My setup has telemetry disabled. Is there a way to see what's been turned off?**

Claude Code 2.1.326 addressed this in two places. First, `/status` gained a row that tells you when your provider, or an environment variable such as `DISABLE_TELEMETRY`, is turning features off. Second, a command that is off because of your provider, your sign-in or an environment variable like that one now explains why, where it used to answer with "Unknown command". On 2.1.326 or later, running the command again or checking `/status` should show the reason.